Arabic, Hindi and Bengali each have a row in Anthropic's zero-shot Global-MMLU results for Claude. Global-MMLU extends the MMLU test set to 42 languages, and the values below are percentages of the same model's English score, intended for comparing languages within a model and not for ranking models.

| Language | Claude Fable 5.2 | Claude Opus 5.6 | Claude Sonnet 5.6 | Claude Haiku 5.5 |
| --- | --- | --- | --- | --- |
| Arabic | 99.6% | 99.2% | 98.7% | 96.6% |
| Hindi | 99.4% | 99.2% | 98.8% | 96.6% |
| Bengali | 99.2% | 98.8% | 98.0% | 95.4% |